One handoff from the person who ran setup to the engineering team is easy to overlook. Anyone who will call Claude Models on Google Cloud (Anthropic managed), Anthropic's Claude API accessed through a Google Cloud project, requires an identifier that is located in the Claude Console. That identifier is the workspace ID. Copy it after opening the Claude Console from the Claude page in the Google Cloud console, and share it with each developer.